The Levels connector for Claude has a provision for Coaches, the Levels term for people who coach Clients. A Coach can use the connector to read data for Clients who have consented. Access stops at reading: the listing in the Claude marketplace states that "Coaches can never change a Client's data." Levels is a service that connects a continuous glucose monitor, food logs and lab results.